# Three Ways to Automate Slash Command Checks, Compared

The command-development skill of the plugin-dev plugin (anthropics/claude-plugins-official) offers three automated approaches in its testing-strategies reference. They draw on two helper scripts: `validate-command.sh` checks a command file's structure, and `validate-frontmatter.sh` checks its YAML frontmatter fields.

| | Test suite | Pre-commit hook | CI workflow |
|---|---|---|---|
| File | `test-commands.sh` | `.git/hooks/pre-commit` | `.github/workflows/test-commands.yml` |
| Files checked | Every `.md` file in `.claude/commands` | Staged command files only | Every `.claude/commands/*.md` file |
| Structure check | Yes | Yes | Yes |
| Frontmatter check | Yes | No | Yes |
| TODO check | No | No | Yes |

The test suite keeps going after a failure. It adds each failed check to `FAILED_TESTS` and finishes with `exit $FAILED_TESTS`, so the exit code equals the number of failures.

The pre-commit hook behaves differently. It collects staged files with the line below, exits 0 when no commands changed, and exits 1 at the first file that fails `./scripts/validate-command.sh`.

```bash
COMMANDS_CHANGED=$(git diff --cached --name-only | grep "\.claude/commands/.*\.md")
```

The GitHub Actions workflow runs on `push` and `pull_request` using `ubuntu-latest`. After running both validators over each command file, it adds a step that neither of the other two approaches has, which fails the job when a TODO remains in the commands directory:

```yaml
      - name: Check for TODOs
        run: |
          if grep -r "TODO" .claude/commands/; then
            echo "ERROR: TODOs found in commands"
            exit 1
          fi
```

Paths differ between the examples. The suite calls `./validate-command.sh` and `./validate-frontmatter.sh`, while the hook and the workflow call their validators under `./scripts/`.